Two places reveal that a certificate authority (CA) was added to a Claude Enterprise MCP tunnel, and both deliver their information over Anthropic's content delivery network (CDN). One is available only if it has been turned on: the Compliance API. The other is the tunnel's own page in claude.ai, found under **Organization settings > Tunnels** at https://claude.ai/admin-settings/tunnels.